**Why an Admin API key does not work for removing a service account from a workspace**

Holding an Admin API key is not enough to take a service account out of a workspace through the Claude API. That operation refuses Admin API keys and requires an OAuth access token with the `org:admin` scope instead. The rule belongs to `DELETE /v1/organizations/workspaces/{workspace_id}/service_accounts/{service_account_id}`, the endpoint named Delete Service Account Workspace Member.